**The link to a Claude profile**

A Claude profile, the page where a user shares artifacts under a unique @name, is reached at a link that follows this pattern:

`claude.ai/u/your-username`

The last part of the address, shown here as your-username, stands for the username the person picked. Claude profiles and usernames are in beta and are available on Max and Ultra plans, according to Anthropic's changelog entry of December 15, 2026.